**Shipping and promoting with the Ankra plugin**

Taking a repository's code live and moving a change into production are separate jobs in the Ankra plugin from the Claude marketplace. Getting the current repository's code to a live, verified deployment on Ankra Pipelines, with day 2 wired up, is the work of `/ankra-ship-service`. Carrying an already verified change from dev or staging into production, on a single cluster or on many, falls to `/ankra-promote`.